The List Workspace Members response in the Claude API has four top-level fields. `data` is an array of WorkspaceMember objects, `first_id` is a string or null, `has_more` is a boolean, and `last_id` is a string or null.

```json
{
  "data": [
    {
      "type": "workspace_member",
      "user_id": "user_01WxYzAbCdEfGhJkMnPqRsTu",
      "workspace_id": "wrkspc_01AbCdEfGhJkLmNpQrStUvWx",
      "workspace_role": "workspace_admin"
    }
  ],
  "first_id": "first_id",
  "has_more": true,
  "last_id": "last_id"
}
```

The members themselves are in `data`; the other three fields support pagination.